A bike-share repair dispatcher sends Claude five fixed instruction blocks, then a sixth with a timestamp and a mechanic's report. The developer tried a single top-level switch for reuse and got no reads.

That switch is automatic caching, a top-level `cache_control` field in Claude prompt caching. It places the breakpoint on the last cacheable block, which here is block 6, the one that changes every request. An explicit breakpoint on block 5 solves it, and every subsequent request reads the cached prefix. With the Python SDK:

```python
client = anthropic.Anthropic()

response = client.messages.create(
    model="claude-opus-5-6",
    max_tokens=1024,
    system=[
        {"type": "text", "text": "<role>"},
        {"type": "text", "text": "<parts list>"},
        {"type": "text", "text": "<station map>"},
        {"type": "text", "text": "<priority rules>"},
        {
            "type": "text",
            "text": "<worked examples>",
            "cache_control": {"type": "ephemeral"},
        },
    ],
    messages=[{"role": "user", "content": "<timestamp and report>"}],
)
```

Block 5 is the right place because it is the last block that stays the same across requests.